Input at $8 USD per million tokens (MTok) and output at $40 USD per MTok was the launch pricing of two Claude Platform models that arrived on November 9, 2026, both aimed at long-horizon agentic work and demanding reasoning. One of them required the organization to have passed an Anthropic verification program, such as the Cyber Verification Program: that model was Claude Mythos 5.2, with the ID `claude-mythos-5-2`. The other was Claude Fable 5.2, with the ID `claude-fable-5-2`.